`events/subscribe` is the method for the webhook delivery mode of MCP Events, the Model Context Protocol's Beta event extension. The client calls it to register a callback URL, which must be `https`. The server then POSTs signed events to that URL under a TTL (time to live) that can be renewed. Webhook suits remote servers and clients that can't hold a connection.